A developer who wants Claude to search the web, run Python or keep memory across sessions doesn't have to design a custom tool from scratch on Claude Platform. Needs like these are common enough that Anthropic provides ready-made versions, called built-in tools. The question to ask about each one is who executes it. When Anthropic's infrastructure does the work, it is a server tool; web search is an example. When the work happens in the developer's own environment, as with bash, it is a client tool.